# Troubleshooting: MCP implementations disagree about a tool result

**Symptom.** A Model Context Protocol (MCP) server answers `tools/call` with both `content` and `structuredContent`, and its author finds that implementations don't agree on how to handle the result.

**Background.** The MCP roadmap last updated 2026-11-16 recognizes this problem. The `tools/call` interface allows a result to carry `content` and `structuredContent` at the same time. That allowance has confused authors of servers and clients alike and has led to diverging implementations.

**Is a fix planned?** A deliverable called "tool result shape" addresses it. The Core Primitives Working Group, which is forming during this roadmap period, would redesign the `tools/call` interface to resolve fidelity disparities among return types and to streamline how structured and unstructured output are handled. The roadmap reflects current thinking rather than firm commitments, so the redesign could be delivered differently or deferred.

**Could content annotations help?** Content annotations in the MCP specification declare the intended audience and the priority of a piece of content. According to the roadmap, applying them to tool results and resources could resolve the visibility confusion described in SEP-2200 (a SEP is a Specification Enhancement Proposal). Two cautions apply. Most implementers haven't adopted these annotations and may not know what they are for, and the roadmap says that deprecating them should be considered if they turn out not to be useful.

**Who is responsible?** Tool result shape and annotations both belong to priority area 4, "Improved Primitives". Its Core Maintainers are Kurtis Van Gent, Peter Alexander and Den Delimarsky, and anyone interested in contributing can reach them on Discord.